**I'm going through the types in the Claude API's Google data controls and spotted `BetaGoogleManagedProjectStorageFailedCheck`. Does one of these sum up a whole failed verification?**

It is narrower than that. In the beta Data Controls API for Google-managed projects, a `BetaGoogleManagedProjectStorageFailedCheck` object describes one check that a storage verification attempt failed. The unit is the individual check, not the attempt as a whole. It belongs to the storage side of the API, the customer-owned storage control, which is the customer's Cloud Storage bucket set for each region for Claude on Google Cloud's Agent Platform.